AI Fluency for Scientists, a beta course on Claude Academy, states that AIs tend to give generic answers unless they have context about the user's work. Its section "Give AI the context and goals it needs" therefore shows what an AI needs to know to be helpful and how to make that context persist between sessions.